**Worried about kiosks in the field**

Museum guide kiosks across several cities reach Claude through gateway servers that are awkward to reconfigure. The vendor now wants to build a separate curator tool whose safety data lands in the vendor's own cloud bucket. The developer fears that creating another workspace will invalidate the credentials on those gateways, and has booked a maintenance night just in case.

That night can be cancelled. On Claude Platform, a new workspace has no effect on existing workspaces or on their Developer API keys, so the gateways keep using the workspace and keys they have.

The new workspace is the one to configure for Enterprise Frontier Safeguards (EFS), the beta Zero Data Retention option that applies to a whole workspace. The curator tool sends that workspace's Developer API key or workspace ID. EFS workspaces must not receive protected health information (PHI).